**Who actually runs the end-to-end test on a Claude Enterprise MCP tunnel? I'm the engineer who brought up the Docker Compose stack, and I can't find a test button on my side.**

The test happens in claude.ai and is done by a member of your organization. Once an Owner has added the MCP server as a custom connector, the member opens their connector settings in claude.ai, finds that connector, and clicks **Connect** to sign in. The member then asks Claude to use one of the connector's tools, which sends a real call through the tunnel. Your part as the engineer comes right after: you read the log of the stack's proxy, `mcp-proxy`, to see how your MCP server responded.